An event planning bot checks venue availability through async tools. Its developer discards one of Claude's responses and, following the async tools procedure for a response that you leave out, needs to alter the `user` message sent last. The plan is to send the corrected message as the next small request.

That can't work on a message thread, the beta Messages API feature (header `message-threads-2026-08-12`) in which the server stores the conversation and continue requests send only new messages. A thread is append-only, and a later request can't change an earlier message.

Make the change locally instead:

1. Edit the last `user` message in your own copy of the conversation, which leaves the discarded response out.
2. Replay that copy in a new thread, sending the full `messages`, `system` and `tools` (the wait tool among them) with `"thread": {"type": "create"}`.
3. Continue from the new response's `id`.